**Is a `Skills` list enough by itself?**

*Quick sanity check from someone porting to the Anthropic Go SDK: skills live in `Container`, so I can leave `Tools` empty, right?*

No. On the Messages API, Agent Skills depend on a code execution tool being declared in the same request. The skills go in `Container` and the tool goes in `Tools`, and both have to be present:

```go
skills := []anthropic.SkillParams{
    {Type: anthropic.SkillParamsTypeAnthropic, SkillID: "pptx", Version: anthropic.String("latest")},
}

// inside anthropic.MessageNewParams
Container: anthropic.MessageCreateParamsContainerUnion{
    OfContainers: &anthropic.ContainerParams{Skills: skills},
},
Tools: []anthropic.ToolUnionParam{
    {OfCodeExecutionTool20260521: &anthropic.CodeExecutionTool20260521Param{}},
},
```

The empty `{}` on the tool struct is fine, because its `Name` and `Type` fields are constants whose zero values marshal correctly. Neither part is beta, so the request runs on `client.Messages.New`.